ContentBlockDelta is the event type in a Claude API stream that carries chunks of the actual generated text. It is sent repeatedly during a streamed response, after ContentBlockStart and before ContentBlockStop. Because the words of the reply travel in these events, their content is what a chat application displays to its users.